**Q: My Python Agent SDK app gets results from the `Agent` tool, but the keys change from call to call. How do I tell which shape I have?**

Check `status` first. The built-in `Agent` tool, which launches a subagent, returns the subagent's result in one of three variants, and `status` identifies the variant. `"completed"` is a finished task, `"async_launched"` is a background task, and `"remote_launched"` is a task that Claude Code dispatched to a cloud session. In the remote case, `sessionUrl` links to that session and `taskId` identifies it. You read the value from `UserMessage.tool_use_result`, and the Python SDK doesn't export these shapes as types.

```python
def describe(result: dict) -> str:
    if result["status"] == "completed":
        return f"finished: {result['agentId']}"
    if result["status"] == "async_launched":
        return f"background: {result['agentId']}"
    return f"cloud: {result['taskId']} at {result['sessionUrl']}"
```